Nobody on a veterinary-scheduling team knew that their app was corrupting conversation history until months after launch. The shared API client they import had been rescuing those calls quietly: on a certain 400 it removed Claude's earlier reasoning, tried again and returned a normal reply.

That 400 comes from the Claude API's preserved-thinking check, which fails when the conversation before a replayed `thinking` block has been edited. The error tells the caller that an edit exists and needs to be found. When middleware hides it, the caller loses that signal.

A library, proxy or gateway should not hide the 400. If its code catches the error, strips thinking and retries on the caller's behalf, it should log that it did so. The client's maintainer can keep the retry and add a log entry each time it runs.